A solo developer found a list of agent examples inside a cloned repository and wanted to know how far to trust it before basing a product on it. The file was references/examples-bank.md, the example bank of the launch-your-agent skill for Claude Code (GitHub repository anthropics/launch-your-agent). It gathers three kinds of material for Claude Managed Agents (CMA): official cookbooks, real production deployments and archetypes to offer as examples.

The file states its own sourcing rule. Everything in §1–§3 traces to an official Anthropic cookbook, docs page or Claude/Anthropic blog post, while the authors' unvalidated ideas are kept apart in §5, the backlog. It was collected on 2026-06-14, and it says, "Live sources win over this file." Where current documentation disagrees with the bank, the developer should follow the documentation.